# Worked example: moving a User to `workspace_developer`

Suppose that a colleague is currently a `workspace_user` in one of your Workspaces and should become a `workspace_developer`. The Claude API handles this with Update Workspace Member, which is a beta organization endpoint.

**Fill in the path.** The URL needs two string path parameters. For this example the ID of the Workspace (`workspace_id`) is `wrkspc_01AbCdEfGhJkLmNpQrStUvWx`, and the ID of the User (`user_id`) is `user_01WxYzAbCdEfGhJkMnPqRsTu`.

**Choose the role.** The body parameter `workspace_role` names the role that the User will have after the change, not the one held today. It takes one of five `BetaWorkspaceRole` values: `"workspace_admin"`, `"workspace_billing"`, `"workspace_developer"`, `"workspace_restricted_developer"` or `"workspace_user"`. Here the choice is `"workspace_developer"`.

**Assemble the call.**

```bash
WORKSPACE_ID=wrkspc_01AbCdEfGhJkLmNpQrStUvWx
USER_ID=user_01WxYzAbCdEfGhJkMnPqRsTu

curl https://api.anthropic.com/v1/organizations/workspaces/$WORKSPACE_ID/members/$USER_ID \
    -H 'Content-Type: application/json' \
    -H 'anthropic-version: 2026-10-21' \
    -H "Authorization: Bearer $ANTHROPIC_API_KEY" \
    -d '{"workspace_role": "workspace_developer"}'
```

**Inspect the result.** What comes back is a `BetaWorkspaceMember` object. The example 200 response for this endpoint includes `type` with the value `"workspace_member"`, along with `user_id`, `workspace_id` and `workspace_role`, so `workspace_role` is the key to check for the new role.

**Vary it.** To make the same person a workspace admin instead, keep the URL and headers as they are and replace the last line with `-d '{"workspace_role": "workspace_admin"}'`.